**From change descriptions to formatted commits in an Agent Skill**

"Fixed bug where dates displayed incorrectly in reports" should become `fix(reports): correct date formatting in timezone conversion`, with a body line underneath. "Added user authentication with JWT tokens" should become `feat(auth): implement JWT-based authentication`, again followed by a body line. An Agent Skill on Claude Platform teaches this format by listing several such input/output pairs and finishing with a rule that summarizes them: "type(scope): brief description, then detailed explanation." Teaching through pairs like these is what Skill authoring calls the examples pattern.